**I assumed that as long as our MCP server keeps sending progress updates, Claude Desktop on 3P keeps waiting. Yet calls still time out, especially when people have to log in first. What am I missing?**

That assumption is wrong for `toolTimeoutSec`, the per-server limit on one tool call that you set on a remote `managedMcpServers` entry. Progress messages from the server do not extend it.

Logging in uses up the same clock. Any time a user spends on a sign-in or consent step during the call counts toward the limit, so a slow sign-in can exhaust it before the tool finishes. For a server that asks for sign-in, choose a generous value. The field takes a whole number of seconds from 5 to 3600 and ignores anything else.